Can someone disable the Compliance API in Claude Console without the change being logged? No. Although other activity, apart from Access Transparency events, is not recorded during the off period, the disable itself reaches the Activity Feed, and so does a later re-enable. The audit trail thus identifies who made each change and its time. The entry to look for is `org_compliance_api_settings_updated`.